**Copy error details** is a button on the Claude for Office add-in's connect-failed screen that copies an error paste. The `debug` command of Anthropic's claude-for-msft-365-install plugin tells Claude to always start from this paste when the admin has one. It names the provider and a build SHA, gives a friendly message, and then lists `Request:` (values actually sent), `Manifest params:` (values the deployed manifest carries) and `Raw error:` (the SDK/HTTP error).

```
Claude for Office connection failed (<Provider>)
Build: <sha>

<friendly message>

Request:
  <key>: <value actually sent>
  ...

Manifest params:
  <key>: <value the deployed manifest carries>
  ...

Raw error:
<SDK/HTTP error>
```